`read:claude_code_managed_settings` and `write:claude_code_managed_settings` work only on the organization in which the Enterprise Admin API key was created. In the beta Claude Code Managed Settings API, the first reads whether settings apply organization-wide or by group, the group order, each group's settings, and the defaults for everyone else. The second changes the application mode and group order; creates, replaces, and deletes group settings; and sets, replaces, and clears the defaults.